**Where does the uploaded file's name come from?**

*Odd one: uploading a file from disk with the Anthropic Go SDK sends a sensible name, but uploading from an in-memory reader sends a blank one. I never set a name in either case.*

The SDK gets the name from the `io.Reader` you pass. If the reader has a `Filename()` or `Name()` method, there's a name to send. If it has neither, the multipart part's file name is empty.

A file returned by `os.Open()` has `Name()`, and the SDK keeps only the portion of the path after the last `/`. Opening `/path/to/file.json` therefore sends `file.json`. For a reader without those methods, wrap it with `anthropic.File()`, which accepts the reader, a file name and a content type.